**Q: Custom tool on a Bedrock agent in Terraform: which fields can I set?**

A `tools.custom` entry in the Anthropic Terraform provider's `anthropic_beta_bedrock_agent` resource, a Managed Agents agent on Amazon Bedrock, has four attributes. The schema lists all four as optional: `description`, `input_schema`, `name` and `permission_policy`.

The first three are strings. `name` is the tool's unique name, `description` tells the agent what the tool does so it can decide when to use it, and `input_schema` holds the JSON Schema for the tool's expected input parameters. `permission_policy` is a nested attribute that the server evaluates for each call, and it defaults to `always_allow`.